Checking the NetworkPolicy of Claude Code's self-hosted Agent Proxy takes three tests, run once the Kubernetes pod is ready. First, the `API:` line of `doctor`, the proxy's diagnostic check, passes in the proxy's container. Second, a runner pod connects to the proxy's Service on port 8443, and a pod in another namespace can't. Third, the proxy's container can't connect to the Kubernetes API, to a host in each range you blocked, or to any address of its own node. If a test fails, fix the policy and apply it again.